One repository at Kenji's e-commerce company costs far more in automated reviews than the others. Its developers push small commits to their branches many times a day.

In Code Review for Claude Code, the review trigger decides when a GitHub pull request gets reviewed, and it affects total cost. The trigger is set per repository in the **Review Behavior** dropdown:

- **Once after PR creation** runs once per PR.
- **After every push** runs on each push, multiplying cost by the number of pushes.
- **Manual** incurs no cost until someone comments "@claude review" on the PR.

Kenji finds that the expensive repository uses After every push, the option that runs the most reviews and costs the most. Switching to either of the other two reduces the number of runs. Code Review requires a Team or Enterprise plan without zero data retention enabled.